**Choosing setting sources by what the agent needs**

An agent written with the Python Claude Agent SDK that must read CLAUDE.md, expand slash commands and apply the team's shared `.claude/settings.json` needs the setting source named `"project"`. If it must also pick up the gitignored `.claude/settings.local.json`, it needs the source named `"local"`. Both names go in the `setting_sources` list of `ClaudeAgentOptions`. The chief of staff agent in the Claude Cookbook has slash commands and memory in its project directory and hooks configured in the local file, so its hook example lists both.

```python
setting_sources=["project"]           # settings.json, CLAUDE.md, slash commands
setting_sources=["project", "local"]  # also settings.local.json
```